**How to get from a codebase to Drift tests with Swagger Contract Testing**

The Swagger Contract Testing plugin in the Claude marketplace has seven skills: `asyncapi-generator`, `asyncapi-parser`, `drift-testing`, `oas-generator`, `openapi-parser`, `pact-coverage` and `pactflow`. Five of them deal with API specs or with Drift testing, and the steps below follow the plugin's own descriptions of those five.

1. **Check whether the service has a spec.** The two generator skills are meant for the case where no spec exists. If one is already available, go to step 3.

2. **Generate the missing spec.** Both generators work from code, rely on a tool called ripwire, and write YAML. Choose `oas-generator` to produce an OpenAPI 3.x spec from a provider codebase. For an event-driven service, choose `asyncapi-generator`, which produces an AsyncAPI 3.x spec from the service codebase.

3. **Turn the spec into Drift test cases.** Pick the parser that matches the format. `openapi-parser` handles complex OpenAPI specs, while `asyncapi-parser` reads AsyncAPI 3.x specs. Either one is intended for a user who wants to generate, write or scaffold Drift tests from a spec.

4. **Verify the implementation.** The `drift-testing` skill uses the Drift CLI to check an API implementation against its OpenAPI specification. It catches spec drift and supports Bi-Directional Contract Testing (BDCT). Its description refers to OpenAPI specifications, so this step matches the OpenAPI route.